The IM-confirmed branch of the `k12-lesson-plan-creation` skill's math reference applies when signals show a teacher likely uses Illustrative Mathematics (IM). It tells Claude to use the discourse routines Compare and Connect, Stronger and Clearer Each Time and Think-Pair-Share, to name 2–3 SMPs verbatim in Section 1 of the plan ("At a glance"), and to keep the tone teacher-friendly, not academic. For MLRs, an IM-specific term, Claude uses Learning Commons Knowledge Graph recommendations. Otherwise the defaults are MLR 2 (Collect and Display) in Explore, MLR 7 (Compare and Connect) in Discuss, and MLR 8 (Discussion Supports) where discussion needs support.